**`{"cache_miss_reason": null}` versus `diagnostics: null`**

`{"cache_miss_reason": null}` from Claude API cache diagnostics means the server-side comparison with the previous request was not ready; look again on the next turn. `diagnostics: null` is a finished answer: nothing diverged before the last cache breakpoint. That second result is no proof of a cache hit, which is shown by `cache_read_input_tokens` in the response `usage` object. Cache diagnostics is opt-in, through a `diagnostics` object on every request, and works only where the platform has it.